The owner of a small bakery chain keeps recipes, supplier sheets and training notes in a Claude project on a Max plan. A marker has appeared showing that the project changed modes, and she has started holding back new files, afraid that answers will grow sloppier and slower.

The marker shows that retrieval augmented generation (RAG) is enabled, meaning Claude now searches her documents for relevant material instead of loading them all at once. Enabling RAG does not lower response quality. Accuracy stays consistent with in-context processing, the mode used while a project fits within the context window, and optimized retrieval keeps response times quick as more files are added. She can upload the supplier sheets she set aside and ask her questions in the usual way. RAG for projects comes with the Pro, Max, Ultra, Team, and Enterprise plans.